**Will a 700,000-word archive fit in Claude Sonnet 5.6's context?**

*My old notes say 1M tokens holds about 750k words, so 700k should squeeze in. Anything I'm missing?*

Your notes describe the older tokenizer. On the current Claude tokenizer, which was introduced with Claude Opus 4.7, 1M tokens is roughly 555k words, or about 2.5M Unicode characters. The figure of about 750k words per 1M tokens applies to models that came before Claude Opus 4.7.

Claude Sonnet 5.6 has a 1M-token context window, so plan around roughly 555k words. By that estimate, a 700,000-word archive is too large to fit in the window at once. These conversions are approximate, and the character figure is a useful second check on your text.